**Q: `inference_geo` doesn't apply on Claude in Microsoft Foundry, so I take it US-only inference there has no premium?**

There is a premium. You're right that the `inference_geo` request parameter is not applicable on Claude in Microsoft Foundry. Deployments hosted on Azure can instead keep inference within the United States by using the US Data Zone Standard deployment type, and those deployments carry the same 1.1x multiplier on the standard rate that the first-party Claude API charges for US-only inference (`inference_geo: "us"`) on Claude 4.6 and later models.

On Foundry, then, the deployment type triggers the multiplier. Budget for 1.1x on any Azure-hosted Claude deployment that uses US Data Zone Standard.